Two values files can each block a Kubernetes upgrade of self-hosted Claude Managed Agents from 0.15.0 or earlier. In the sandbox values file, a deployment with `egress.mode: gateway` has to name the server's Services, and `helm upgrade` fails without them. In the server values file, Helm needs a Boolean that reflects the server Deployment's name. A `cma-server` Deployment takes `false`. A `cma-onprem` Deployment takes `true`, and your commands then use the earlier object names. That Boolean is `earlierNames`, and it stays in the file for future upgrades.